The evidence cite in a cell of an element chart often starts life as an entry in a case timeline. In Anthropic's claude-for-legal `litigation-legal` plugin, the timeline is the job of `litigation-legal:chronology`. The proof matrix, which maps evidence to the elements of a claim, is the element chart built by the `/claim-chart` skill, and that skill is where this division of labor is stated.